**Q: I think my custom skill is done! Is there anything I should double-check before I upload it to Claude?**

Four checks are worth doing first:

1. Reread skill.md, the skill's core file of metadata and instructions, and make sure it is clear.
2. Confirm that the description accurately says when Claude should use the skill, since Claude relies on that field to decide when to invoke it.
3. Verify that every file the skill references, such as a REFERENCE.md or anything in a resources folder, exists in the correct location.
4. Test with example prompts to see that Claude invokes the skill appropriately.

Skills also depend on code execution, so that needs to be enabled in Claude for the skill to work.